**I set `access: "read_only"` on a memory store, yet on my self-hosted Managed Agents sandbox a shell command changed a file in it. Bug?**

That is how enforcement works on self-hosted sandboxes. For Claude Managed Agents memory stores (public beta), the meaning of `"read_only"` depends on where the session runs. On cloud sandboxes, the mount at `/mnt/memory/<store-name>/` is read-only at the filesystem level. On self-hosted sandboxes, the directory is a local copy that the SDK worker downloads and syncs. Read-only access is enforced there by the worker's `write` and `edit` tools and by the upload path back to the store. The filesystem does not enforce it, so `bash` can still alter the local copy. Don't count on the local files staying unchanged during a self-hosted session.